**A short answer that spawned session after session**

Dmitri builds a command-line tool that has its own `--bg` option. A Claude Code session running without a terminal asked which option name he preferred, and he replied with just `--bg`. The answer never arrived, and new sessions kept appearing in his list.

He hit a problem that Claude Code v2.1.299 fixed. Claude Code has its own `--bg` and `--background` flag, as in `claude --bg`, for starting background sessions, which appear in agent view (research preview). Before that release, a prompt or reply of `--bg` or `--background` to a background session could be taken for the flag and start new background sessions over and over.

Version 2.1.299 began reading those words as the flag only before any bare `--` separator and outside another flag's value. It refuses an ambiguous position instead of guessing. Dmitri needs v2.1.299 or later to get this fix.